A climbing gym's route database just gained a new record layout, and the nightly import fails with a 529 on one call and a 429 on another. No text was generated. The developer starts rewriting the prompt, suspecting `claude-sonnet-5-6` disliked it.

The prompt may be innocent. The import uses structured outputs on the Claude API, which supplies a JSON schema through `output_config` for Claude's reply to follow. The API compiles that JSON output schema, and it can return a 429 or 529 error during compilation, before Claude runs at all.

The remedy is to retry the request later. The import job can set the failed route aside and send it again after a wait. A 400 error is a different case: it means the API rejected the schema, which then has to be edited.